Shortly before a client demo, Yusuf finds that the Zoom meeting screen in a cooking school's React Native app no longer works after a package upgrade. He has little time and wants a short, ordered list of things to check.

The `zoom-meeting-sdk-react-native` skill has one. The skill is part of the partner-built Zoom plugin in Anthropic's repository anthropics/knowledge-work-plugins, and its Operations entry is `RUNBOOK.md`, described as a "5-minute preflight and debugging checklist."

It also includes three troubleshooting documents, on common issues, version drift, and deprecated items and contradictions:

```
troubleshooting/common-issues.md
troubleshooting/version-drift.md
troubleshooting/deprecated-and-contradictions.md
```

Yusuf can work through the runbook first. Because his trouble followed an upgrade, the version drift document is a sensible second stop. The skill also says that the docs current at its writing noted React Native support up to `0.75.4`.